Seeing 5-minute cache writes in a Claude API response can be surprising when every `cache_control` marker you set has a 1-hour TTL. Server tools such as web fetch or code execution can explain it: with prompt caching enabled, the API places its own breakpoint on their results, and that breakpoint ignores your TTL in favor of the 5-minute default. The response `usage` lists these writes under `cache_creation.ephemeral_5m_input_tokens`.